A university help desk has indexed its housing guides and its financial aid guides as two separate collections in Amazon Bedrock. The staff programmer now has to tell the chat app where those collections are.

In the Claude Customer Support Agent, a quickstart in Anthropic's anthropics/claude-quickstarts repository, knowledge bases are registered in code. The programmer opens `ChatArea.tsx` and edits the `knowledgeBases` array, which has the type `KnowledgeBase[]`:

```typescript
const knowledgeBases: KnowledgeBase[] = [
  { id: "your-knowledge-base-id", name: "Your KB Name" },
  // Add more knowledge bases as needed
];
```

Each entry pairs an `id` with a `name`. The ID comes from the knowledge base overview in Amazon Bedrock. Because the array accepts several entries, the programmer can add one line for housing and another for financial aid. The application uses the listed knowledge bases for context retrieval during conversations.